**Q: After our fallback switches a conversation to another Claude model, I see `model_binding_mismatch` entries in the response. Is my harness corrupting history?**

No. Those entries are expected after a model switch, and they are unbilled. The Claude API runs two checks on a replayed `thinking` block. The model check asks whether the current model reads blocks from the model that produced them; a block it cannot read is dropped, and `model_binding_mismatch` reports that. The prefix check asks whether the conversation before the block is unchanged, and its entry is `prefix_binding_mismatch`. Only the second one is a finding about your harness. A model switch by itself never fails the prefix check, so look for `prefix_binding_mismatch` when hunting for edits.